Three jobs fall to you once the tool runner, the SDK helper that can run the agentic loop, is out of the picture for Claude's beta browser toolset. First, include the driver (the object that operates the browser) in the request's `tools`. Second, find the calls to its members, the individual browser actions, in the response. Third, produce an answer for each one, stopping execution at the first failure. For that third job the Anthropic Python SDK gives the driver `tool_result`, and the TypeScript SDK gives it `toolResult`:

```typescript
const result = await browser.toolResult(call);
```